**Facebook, Reddit and TikTok cookies on Anthropic websites**

`_fbc` (2 years) and `_fbp` (90 days) from Facebook, `_rdt_uuid` and `_rdt_cid` (1 year each) from Reddit, and `_ttclid` (90 days) from TikTok are targeted marketing cookies on .anthropic.com and claude.ai. They belong to Anthropic's Marketing category, which is not necessary to deliver the Services. Every cookie in that category is third-party, with Google, Twitter and Microsoft providing the rest.